**Q: Checking my reading of the Zoom plugin's retry helper: `retries: 4` means up to five calls in total?**

Yes. The generic `retry<T>` function in the Zoom plugin's distributed meeting fallback reference (anthropics/knowledge-work-plugins) calls `fn` up to `retries + 1` times. Its `RetryOptions` hold `retries`, `baseMs` and `maxMs`.

```ts
export async function retry<T>(fn: () => Promise<T>, opts: RetryOptions, isRetriable: (e: any) => boolean): Promise<T> {
  let lastErr: any;
  for (let i = 0; i <= opts.retries; i += 1) {
    try {
      return await fn();
    } catch (e) {
      lastErr = e;
      if (i === opts.retries || !isRetriable(e)) break;
      await sleep(backoff(i, opts.baseMs, opts.maxMs));
    }
  }
  throw lastErr;
}
```

Between attempts it sleeps for `backoff(i, baseMs, maxMs)`, an exponential delay with random jitter. Fewer calls happen when `isRetriable(e)` returns false, because the loop stops early. Whenever it gives up, it throws the last error it caught.